To continue from Claude's earlier reasoning on a later request, the Claude API needs the complete thinking and proof that Claude authored the block. Both come from one encrypted value carried in each thinking block. Whether the visible text was summarized or omitted through `display`, that value comes out the same. Developers should treat it as opaque, which rules out parsing its contents or assuming a particular length. The field is named `signature`.